Suppose a Claude apps gateway should charge specific Sonnet 4.6 rates on its `bedrock-eu` upstream and count only 85% of each metered amount, overridden or list-priced. The rates are written per million tokens in USD, and the legacy `cache_write` key covers both cache write rates. In `gateway.yaml` the operator expresses this with `overrides` and `multiplier` under `pricing`, a block that Claude Code versions before v2.1.227 reject at boot:

```yaml
pricing:
  multiplier: 0.85
  overrides:
    - upstream: bedrock-eu
      model: claude-sonnet-4-6
      input: 3.30
      output: 16.50
      cache_read: 0.33
      cache_write: 4.125
```